Seven model IDs are open to a developer who wants an autonomous agent to run on Opus. One of them has a date suffix, `claude-opus-4-5-20251101`. The other six are undated: `claude-opus-4-6`, `claude-opus-4-7`, `claude-opus-4-8`, `claude-opus-5`, `claude-opus-5-5` and `claude-opus-5-6`. These make up the Opus models supported by Claude Managed Agents, which is in beta.